**I figured Claude Code's `web-fetch` subagent just uses whatever model my conversation is on. Is that right, and can I pick?**

That's only the fallback. By default, `web-fetch`, the built-in subagent that reads web pages for Claude, uses whichever model the `haiku` model alias points to. It switches to the model of the conversation that launched it only when it can't use that one, for example when your `availableModels` allowlist excludes it.

You can choose the model yourself. The way to do so is to configure Claude Code to run every subagent on one model, which then covers `web-fetch` too.